**The `[ $# -ge 2 ]` guard in claude-for-msft-365-install scripts**

`[ $# -ge 2 ]` is the guard that each flag in a shell script's argument parser needs, according to the `verify` skill of Anthropic's claude-for-msft-365-install plugin. It tests that at least two arguments remain. Without it, passing `--flag` as the final argument makes `shift 2` fail under `set -e`, and the script exits 1 with no output. The skill tells testers to probe the argument parser for this case.

```bash
[ $# -ge 2 ]
```